**Which engineering skills gain value in 2026, per Anthropic's Agentic Coding Trends Report, and what's the payoff?**

Anthropic's 2026 Agentic Coding Trends Report forecasts that in 2026 the value of an engineer's contributions shifts to four areas: system architecture design, agent coordination, quality evaluation and strategic problem decomposition. The payoff it describes is greater reach. Engineers who master orchestration, meaning directing AI agents that write code and evaluating what they produce, can shepherd multiple features through development simultaneously. That lets them apply their judgment across a broader scope than individual implementation previously allowed.